For a monthly review, an operations lead at a design agency makes thirty separate requests, one for each day of April, and then stitches together the results on which connected tools staff used in Claude.

One date-range query to the Claude API's beta Get Connector Usage endpoint covers the month. Setting `starting_date` enables rollup mode, which returns one row per entity aggregated over the whole range:

```
GET /v1/organizations/analytics/connectors?starting_date=2026-04-01&ending_date=2026-05-01
```

`starting_date` is a UTC date in YYYY-MM-DD format, it is inclusive, and it can be no earlier than 2026-01-01. `ending_date` is exclusive, so this request covers April 1 through April 30. The single-day `date` parameter must be left out, since a request uses one or the other. Access requires a Claude Enterprise plan and an API key with the `read:analytics` scope.